Artifact links in a Claude organization data export (Team and Enterprise plans) open only under certain conditions. The person must sign in with an active Claude account that has access to the artifact. A link fails if the artifact is no longer available, and links don't open while artifacts are turned off or unavailable for the organization. Keeping a personal copy means opening the artifact and then exporting or downloading it, if that option is available.